A 400 from Get Connector Request Block in the Claude API's beta Connectors API results when the target organization is given in a form other than a UUID or an `org_`-prefixed ID. A 404 results when the named organization is not a child of the key's parent organization, or lacks the Connectors API. That API serves only Claude Enterprise organizations, not Claude Platform (Claude Console) organizations or those with HIPAA readiness enabled. Both errors concern the value passed in `organization_id`, the query parameter that picks a child organization to read.